The `schemars` feature of the `anthropic` crate, Anthropic's beta Rust SDK for the Claude API, adds JSON schemas derived from your own Rust types. Those schemas are meant for structured outputs. Because `schemars` is a Cargo feature, an optional part of the crate, it is enabled from the command line:

```bash
cargo add anthropic --features schemars
```